URL-encoding rules for project tags in the Usage and Cost Analytics API (beta header `analytics-usage-cost-2026-08-24`) differ for values and keys. In a URL written by hand, a value is encoded when it has spaces or other special characters such as `+` or `&`. In a key, a `+` or `=` is encoded. The value `R&D` is written like this:

```
tags[claude_project][team][]=R%26D
```

The SDK and the `ant` CLI do this encoding themselves, so input given to them should not be encoded first.